Claude Sonnet 3.7 and Claude Haiku 3.5 were deprecated on different dates but shared a retirement day on the Claude API. Anthropic deprecated `claude-3-7-sonnet-20250219` on October 28, 2025 and `claude-3-5-haiku-20241022` on December 19, 2025, then retired both on February 19, 2026. Claude Haiku 3 (`claude-3-haiku-20240307`) was not retired that day. It was deprecated instead, meaning it still functioned but was no longer recommended, and its retirement came on April 20, 2026. Partner-operated platforms such as Amazon Bedrock follow their own schedules.